A developer who wants a Claude Code plugin to work with a Model Context Protocol (MCP) server might ask to "connect external service", "use .mcp.json", "set up Model Context Protocol", "configure MCP in plugin", "integrate MCP" or "add MCP server". Those requests, along with a mention of "${CLAUDE_PLUGIN_ROOT} with MCP" or a discussion of the SSE, stdio, HTTP and WebSocket server types, are the triggers named in the description of mcp-integration. That skill (version 0.1.0) lives in anthropics/claude-plugins-official on GitHub, among the seven skills of the plugin-dev toolkit.